A more capable Claude model, such as Opus or Fable compared with Sonnet, is better at handling ambiguity and at long tasks where one wrong step affects everything that follows. On work of that kind it is more likely to reach the right answer, and it often does so in fewer turns. A less capable Claude model has a different strength: it answers faster, and it does its best work on specific, more bounded tasks.